Activity Metrics is the productivity metrics tracking that comes built into Claude Code. Anthropic's guide "Scaling agentic coding across your organization" says that its insights include lines of code accepted, suggestion accept rate, activity trends, spend tracking and team insights. The guide presents Activity Metrics in its chapter on measuring ROI (return on investment), in addition to team-level measures such as sprint throughput and time-to-completion.